A person who wants to recognize bias while talking with an AI can learn tactics for doing so on Claude Academy, together with an account of what bias is and the reasons it may arise. This material sits in the "Capabilities and limitations" part of the "How AI works" collection, under the title "Why does bias exist in AI models?".